In the Claude Agent SDK, `plan` mode routes some calls according to whether auto mode's classifier review is on. The affected calls are shell commands that aren't read-only (except some critical-path removals) and `WebFetch` calls to domains that aren't preapproved documentation domains, when no allow rule approves them. With review on, the classifier approves or refuses the call and your `canUseTool` callback isn't involved. With review off, or with auto mode unavailable, the call reaches the callback.